**The `disableAutoMode` setting**

`disableAutoMode` is a managed setting that admins use to disable auto mode, the Claude Code permissions mode in which Claude makes permission decisions on the user's behalf. It covers the CLI and the VS Code extension. Anthropic's March 24, 2026 announcement tells admins to set it as follows in their managed settings:

```
"disableAutoMode": "disable"
```